After a busy week, a developer relations manager has two lists: people who wrote in the user forum and people who signed up for her company's workshop. The sales team asks whether either list deserves attention. The Common Room plugin's Contact Signals Interpretation Guide, a reference file in the plugin's contact-research skill, rates both behaviors highly among its activity signals.

A community post or reply is a high engagement signal, because the guide takes it to mean that the contact has a question, problem or idea. Registering for an event or attending one is a strong engagement and intent signal, and the guide lists registration and attendance together in a single row. She can tell sales that forum posters are engaged and have something on their minds, and that workshop registrants and attendees show intent as well as engagement.